**Telling a missing file from a blocked file in a Claude Code cloud session**

A file that won't open in a cloud session may be gone, or the session's permission settings may forbid reading it. A change listed under Claude Code 2.1.281 (September 23, 2026) let users tell these two situations apart, because the message now said which one had occurred. The message appeared on the file card that Claude Code on the web displays when a cloud session is unable to open a file.